**Nested schemas of the error types in `anthropic_beta_deployments`**

`agent_archived_error`, `mcp_egress_blocked_error`, `unknown_error` and the other error types under `items.paused_reason.error.error` each have a nested schema entry in the documentation of the `anthropic_beta_deployments` data source, part of the Anthropic Terraform provider (public beta). These entries list no attributes of their own. Each consists of a heading alone, as in this case:

```
### Nested Schema for `items.paused_reason.error.error.agent_archived_error`
```